# Rejected change request: dropping the beta value after a model switch (Python)

**Proposal.** A maintainer moved a Claude Managed Agents project from `claude-sonnet-4-6` to `claude-sonnet-5-6` and suggested treating outcomes as stable from then on. An outcome is a target result plus a rubric that a grader checks while the agent iterates. The change would have removed `managed-agents-2026-04-01` from the project, including this Python SDK call that lists a session's output files:

```python
files = client.beta.files.list(scope_id=session.id, betas=["managed-agents-2026-04-01"])
for file in files:
    print(file.id, file.filename)
```

**Decision.** The change was rejected, for the reasons recorded here.

1. The model switch has no effect on status. Outcomes are in beta on every model, so `claude-sonnet-5-6` uses the same beta feature that `claude-sonnet-4-6` did.
2. The header is how the feature is reached. Beta headers give access to experimental features and new model capabilities before those become part of the standard API, and outcomes depend on `managed-agents-2026-04-01`. It is the single header listed as required.
3. The call above needs the value for its own reason: filtering files by `scope_id` requires that header on the list request, which is why it is passed explicitly.

**Follow-up raised in discussion.** The maintainer asked whether another platform offers outcomes outside beta. It does not among those listed. The Claude API, Claude Platform on AWS and Claude Models on Google Cloud (Anthropic managed) fall under one support entry, which names the Managed Agents API, beta status and all models.